The last-activity check is the first item in the `crm-autopilot` cleanup checklist, from Anthropic's small-business plugin. It flags a deal when an email thread or calendar event in the last 14 days with one of the deal's contacts is newer than `notes_last_updated`, HubSpot's last-activity field. The skill tells Claude to offer to log the missing activity and not to mark the deal itself, because logging the activity updates `notes_last_updated` automatically.